Claude Opus 5 fast mode is a research preview on the first-party Claude API. It is priced at $10 / $50, and Messages API requests must include the beta `fast-mode-2026-02-01`. Claude Opus 5.5 fast mode has simpler terms: $8 / $40, with no beta flag. Amazon Bedrock and Claude Platform on AWS do not support fast mode, and Vertex AI does not offer it on either of these Opus models.